The Trading Comps table in S&P Global's IB/M&A tear sheet is expected to have peer columns. Under the tear-sheet skill in anthropics/financial-services, every comp (comparable company) that the user names gets a column of its own. When the user names none, the skill tells Claude to use the competitors tool to identify 3-5 public peers and pull their multiples and operating metrics. Should the peer queries be attempted and only the company's own multiples be available, those are shown, with selected peer names listed below the table. Private companies get no Trading Comps at all.